"Too many requests, slow down" is what a birdwatching app shows whenever its Python backend gets a 429 from the Claude API. One week the banner appears for a different reason: the monthly spend cap was reached.

In the Anthropic Python SDK, `anthropic.RateLimitError` corresponds to HTTP status 429. The Messages API also uses 429 when it returns the error code `enforced_spend_limit_reached`, so a lone 429 branch swallows both cases. Listing the code's own class above it separates them, and `RateLimitError` then sees only the remaining 429 responses. Reversing the order would hide the spend cap again. The example needs the latest SDK version.

```python
client = anthropic.Anthropic()

try:
    client.messages.create(
        model="claude-opus-5-6",
        max_tokens=1024,
        messages=[{"role": "user", "content": "Describe a wren's song"}],
    )
except anthropic.EnforcedSpendLimitReachedError as e:
    print("Spend cap hit:", e.api_message)
except anthropic.RateLimitError as e:
    print("Other 429, request", e.request_id)
```